**Approval cards in the chat panel**

Since setting her browser to connect automatically, Grace, a junior developer using Claude Code in VS Code, keeps seeing cards in the chat panel that ask her to approve clicks and page visits. Her mentor, in the same editor, rarely sees them.

Those cards are how Claude Code asks for permission before a browser action in a VS Code session. How often they appear depends on the permission mode:

- **Manual and Accept edits modes**: in a session that connected to the browser at start because the Chrome setting **Enabled by default** is on, Claude Code asks before most browser actions on a site that she hasn't allowed.
- **Auto and Bypass permissions modes**: Claude Code can run most browser actions without asking.

Grace works in Accept edits mode, and her mentor uses Auto. To let Claude act on a site, she approves it when the card appears.